**Summaries of idle conversations on Bedrock, Vertex, Foundry and LLM gateways**

Claude Code users on Bedrock, Vertex, Foundry or an LLM gateway can have long, idle conversations summarized once the one-hour prompt cache is on. Subscribers who keep telemetry turned off are covered as well. Both extensions came in Claude Code 2.1.314, which changed where the feature known as idle compaction runs.